**Questions and answers about the Hanover Park plugin for Claude**

*What is it?*
Hanover Park is a plugin in the Claude marketplace. It links Claude to the user's own data in Hanover Park.

*How does the listing describe its purpose?*
The marketplace listing presents the plugin as a way to run an investment firm in real time. It names four kinds of data that become accessible: portfolio, accounting, performance and LP data. LPs, or limited partners, are the investors in a fund.

*Which parts of a firm's investment data can be reached?*
Users can view their investment data and work with it across funds, specific companies and LPs.

*What can a user produce with it?*
According to the listing, once the data is easily reachable in Claude, a user can run analyses and generate investor reports, quarterly letters, slide decks "and more." That closing phrase leaves the list of outputs open.

*What does the listing say about speed?*
It makes two claims about time. The analyses, reports, letters and decks are said to be possible "in minutes." The listing also says that users can "surface insights for your partners that would previously take days to produce by hand." Both statements are the listing's own description of the plugin.